**Q: I have one shared HTTP layer that attaches beta headers for every provider. Will it cover per-message effort on `bedrock-runtime` too?**

It won't. Per-message effort (beta), which changes the effort level mid-conversation through an empty system message, is enabled by `mid-conversation-output-config-2026-07-01`. Other platforms read that value from a header, but Amazon Bedrock (`bedrock-runtime`), the InvokeModel API, expects it inside the request body, in an array named `anthropic_beta`. The relevant body fields look like this:

```json
{
  "anthropic_beta": ["mid-conversation-output-config-2026-07-01"],
  "messages": [
    {"role": "user", "content": "List the open tickets by priority."},
    {"role": "system", "content": [], "output_config": {"effort": "low"}}
  ]
}
```

Give your layer a separate branch for that route. The models it supports there are Claude Fable 5.2, Mythos 5.2, Fable 5.1, Opus 5.6, Opus 5.5 and Sonnet 5.6.